`text_editor` is a client-side tool for the Claude Messages API (`/v1/messages`) that runs in your environment, as does `bash`. A third client-side tool, `memory`, uses client-side memory storage in which you control data retention. Each of the three is HIPAA eligible, and each is eligible for zero data retention (ZDR) under Legacy ZDR as well as under EFS ZDR, the Enterprise Frontier Safeguards arrangement that is in beta.